# Onboarding memo: writing code in a HIPAA-enabled Claude API organization

You are joining a team whose Claude API organization has HIPAA readiness enabled under a Business Associate Agreement (BAA) with Anthropic. Learn these habits before your first change.

**Recognize PHI.** Protected health information includes any individually identifiable health information. Expect it in prompts, in Claude's responses, in attached PDFs and images, and in file names or metadata associated with message content. A file called `rivera-biopsy-results.pdf` can carry PHI in its name alone.

**Know where PHI is not expected.** Under the BAA, workspace names, billing data, support tickets, and user information such as name, email, and phone number are not expected to contain it.

**Keep schemas generic.** Structured outputs and tools with `strict: true` rely on JSON schemas, which the API compiles into grammars and caches apart from message content, without the same PHI protections. Be wary of code that builds a schema from database rows and produces something like this:

```json
{ "type": "string", "enum": ["A. Rivera, biopsy", "M. Chen, dialysis"] }
```

That `enum` holds PHI. Property names, `const` values, and `pattern` regular expressions are restricted in the same way. Put the patient list in the prompt and leave the field as a plain string, because patient-specific information should appear only in message content, where HIPAA safeguards apply.

**Check beta features first.** A feature in beta is generally outside the BAA. The exception is one that Anthropic's feature eligibility table explicitly lists as eligible.

**Watch the edges of coverage.** Data processed by an external tool or service connected to the application is not covered by Anthropic's HIPAA readiness. Flagged content and legal holds also fall outside it.